`x-api-key` accepts only one kind of credential on a direct HTTP request to the Claude API: a Developer API key. The header is optional and is the legacy fallback for `Authorization`. Access tokens don't go in it. They belong in the `Authorization` header, which takes either an access token or a Developer API key in bearer form:

```http
Authorization: Bearer <token>
```

A request may leave `Authorization` out only when `x-api-key` is set.